**Sales asked whether we can sell Enterprise Data Controls to our customers too. I figured `programs.edc` would show who qualifies.**

It won't, because a platform can't offer Enterprise Data Controls to its customers. The `programs.edc` field reports Enterprise Data Controls, so it doesn't apply when you track customers' status in Enterprise Frontier Safeguards (EFS), and your tracking code can leave it out.

The field you want on Claude Platform is `programs.efs` (`Programs.Efs` in C# and Go). Retrieve a customer's user profile with `GET /v1/user_profiles/{id}`, and `programs.efs` shows the overall `status` along with the `features` that the EFS approval covers. The names differ by two letters, so confirm that your code reads `efs`.